An engineering team that wants to know whether Claude Code is changing how fast it ships needs numbers on the work done with Claude's help, namely the pull requests shipped and the code committed. Anthropic released a feature for tracking those figures on January 29, 2026, in public beta, under the name contribution metrics in Claude Code.